No combination of model, platform and API gives a developer a non-beta version of the SDK's automated tool loop for Claude. A project on `claude-fable-5-2` through the Claude API and another on `claude-sonnet-4-6` through Amazon Bedrock both use a beta feature. Using Managed Agents instead of the Messages API, on the Claude API or Claude Platform on AWS, does not change that. This helper is the tool runner, and in the Python SDK it is created under the beta namespace, with `client.beta.messages.tool_runner`.